**Checking what a Slack channel has stored for `enabled`**

An admin wants to see whether one Slack channel has its own stored `enabled` setting in Claude Tag, apart from anything inherited. Leaving out `include_inherited` gives exactly that view. With the Python SDK and an Enterprise Admin API key set as `ANTHROPIC_API_KEY`:

```python
client = anthropic.Anthropic()

channel = client.beta.organization.claude_tag.slack_channels.retrieve(
    "slch_011CZkZmRt4vNq8sHbYw2KdX"
)

print(channel.settings.enabled)
```

The argument is the channel's ID in the API, which starts with `slch_`. The request being made is Get Slack Channel in the Claude Tag API, which is in beta and restricted to Claude Enterprise.